**Q: If `sec-default` holds deny rules in Claude Code, does that also cover a user's mod calling tools on its own?**

It does not. A mod is a Claude Code plugin whose behaviour lives in a hooks module. The "Deny rules hold" protection in `sec-default` concerns a person's hooks answering the `tool.check` or `tool.judge` events. A call that the mod makes itself, through `$.tool.call` or `$.mcp.call`, is outside that protection. The control over those calls is a different administrator option, `allowManagedModsOnly`, under which only the mods the organization deploys through managed settings and the ones built into Claude Code load.